An engineering manager notices that a teammate's ask for a larger spending cap was turned down, and he wants to find out who made that call. The Claude API's beta Spend Limit Increase Requests resource has a type for this, `BetaSpendLimitIncreaseRequestResolvedBy`, which identifies who approved or denied a spend limit increase request:

```
BetaSpendLimitIncreaseRequestResolvedBy = BetaSpendLimitUserActor or BetaSpendLimitScopedAPIKeyActor
```

The answer can take either of two forms: a user actor (`BetaSpendLimitUserActor`) or a scoped API key actor (`BetaSpendLimitScopedAPIKeyActor`). The same two forms make up `BetaSpendLimitIncreaseRequestActor`, but that type names who submitted the request. The manager should read the resolved-by type, since his question is about the denial.